Lena, a home baker, has had Claude Duet buy supplies for her before. This time she asked for a set of cake pans from a store she hadn't tried, and Claude Duet couldn't get the payment through.

This can be a known limitation of Shop Pay in Claude Duet. Shop Pay is Shopify's wallet, which lets Claude Duet pay for purchases the user approves, but some sites can block Claude Duet from paying. When a site does that, Lena may need to finish the purchase herself.

If she thinks Claude Duet itself misbehaved, she can tell it what happened in the chat, and it passes her report to Anthropic's team. Shop Pay is available only in Claude Duet, a research preview for Pro and Max plans in the US, so moving to Claude, Cowork, or Claude Code won't provide it for now.